**Q: New to Claude Code at my company. Every prompt fails with `Your organization's policy could not be read, so this session cannot run a turn.` What should I edit or reinstall?**

The fix here is a handoff: send the error to your organization's administrator. The message means that Claude Code was unable to read the policy that your organization set, and for that reason the session can't run a turn, which is why your prompts get no response. Copy the error text as Claude Code displayed it and pass it to the administrator.